The merchant agent in anthropics/commerce-agents gets a narrow tool set on the Claude Agent SDK. Of the built-in tools it has just `Skill`, with `Task` added as the transport for delegation only if analysis is turned on. Its own tools are allow-listed by name with `permission_mode="dontAsk"` and run through `MerchantToolExecutor`. They cover all of `merchant_agent.tools.registry` apart from `run_analysis` and `load_skill`. The file that registers them is `merchant_tools.py` in `merchant_agent_sdk`.